**The Claude judge in the Cookbook's RAG evaluation**

The end-to-end evaluation in the Claude Cookbook guide "Retrieval augmented generation" (published July 2, 2024) uses a Claude model as a judge; the recorded run used Claude 3.5 Sonnet. For each question, the judge compares the Generated Answer, produced by the retrieval augmented generation (RAG) pipeline, with a reference called the Correct Answer. It writes its reasoning inside `<explanation>` tags and a `true` or `false` verdict inside `<is_correct>` tags, and wraps both in `<content>` tags:

```
<content>
<explanation>The Generated Answer is correct. ...</explanation>
<is_correct>true</is_correct>
</content>
```